**Surely openshell-policy trusts people on my team who are allowed to create sessions?**

Only narrowly. The threat model of the openshell-policy reference in anthropics/claude-quickstarts does not trust whoever can create Claude Managed Agents sessions, beyond letting them choose among the environments and agents that the operator listed. The agent side gets no trust at all: the agent itself, everything it reads, and every process in its NVIDIA OpenShell sandbox are all treated as untrusted. Trust is placed elsewhere, in the policy owner, the operator and agentpolicy account, OpenShell's enforcement and logging, and the Managed Agents API's report of which agent a session has.